WG Members of the MCP SDK Working Group are the maintainers of each official Model Context Protocol (MCP) SDK. Membership is recorded in two places: MAINTAINERS.md in the modelcontextprotocol/modelcontextprotocol repository and the corresponding roles in the modelcontextprotocol/access repository. A maintainer of any official SDK is a member by default. In the group's decision rights, approval of WG Members rests with WG Member sponsors.